# Portability briefing: how far client-side fallback travels

An engineering lead who expects services to change language, cloud or model needs to know where client-side fallback remains usable. The feature retries a refused Claude request on the next model in a developer-supplied list, from inside the SDK.

**Unit of configuration.** It is SDK middleware, code that runs around each request. One setting on a client covers all the requests that the client sends, and the application holds no retry code. A service therefore configures it once per client.

**Languages.** The Claude SDKs for Ruby, PHP, Java, Go, C#, TypeScript and Python include the middleware.

**Platforms.** Seven are supported, every one of them in beta:

- Claude API
- Claude Platform on AWS
- Amazon Bedrock
- Amazon Bedrock (bedrock-runtime)
- Claude Models on Google Cloud (Anthropic managed)
- Claude Models on Google Cloud (Google managed)
- Microsoft Foundry

**Models.** Twelve are listed as supported:

| Family | Model IDs |
|---|---|
| Mythos | `claude-mythos-5`, `claude-mythos-5-1`, `claude-mythos-5-2` |
| Fable | `claude-fable-5`, `claude-fable-5-1`, `claude-fable-5-2` |
| Opus | `claude-opus-5`, `claude-opus-5-5`, `claude-opus-5-6` |
| Sonnet | `claude-sonnet-5-5`, `claude-sonnet-5-6` |
| Haiku | `claude-haiku-5-5` |

**Rollout.** For each project, Claude Code can make the change when given this `/claude-api` command:

```text
/claude-api add client-side fallback to this project, as https://platform.claude.com/docs/en/build-with-claude/refusals-and-fallback/client-side-fallback describes
```